Homeowners chat with a renovation-planning assistant across months of kitchen and bathroom projects. The developer's workaround, deleting the oldest messages, keeps losing early decisions about budget and tile.

Threshold compaction replaces older content with a summary instead. It is in beta and needs two things on a Messages API request: the `compact-2026-01-12` beta header and a `compact_20260112` edit in `context_management.edits`. In Python:

```python
client = anthropic.Anthropic()

response = client.beta.messages.create(
    betas=["compact-2026-01-12"],
    model="claude-opus-5-6",
    max_tokens=16000,
    messages=messages,
    context_management={
        "edits": [
            {
                "type": "compact_20260112",
                "trigger": {"type": "input_tokens", "value": 80000},
            }
        ]
    },
)
messages.append({"role": "assistant", "content": response.content})
```

Summarization begins when input tokens reach the trigger, here 80,000. Without a `trigger`, the threshold is 150,000 input tokens, and the lowest accepted value is 50,000. Appending `response.content` carries the `compaction` block into the next request. Because `max_tokens` also caps the summary, leave room for a long one.